**Q: I finished the product-legal setup last week and only just added Linear. How do I get the plugin to notice, and where does it keep that information?**

Re-run the integration check for the product-legal plugin (Anthropic's anthropics/claude-for-legal repository):

```
/product-legal:cold-start-interview --check-integrations
```

This re-probes connectors without repeating the interview. The cold-start interview stores its Part 0 answers, covering who uses the plugin and what is connected, in the plugin config at `~/.claude/plugins/config/claude-for-legal/product-legal/CLAUDE.md`. They go into two sections, `## Who's using this` and `## Available integrations`, placed immediately after `## Who we are`. The interview also updates `## Outputs` so the work-product header depends on the user's role.